A graduate student deletes old downloads from her laptop because Claude Desktop seems to be complaining about space, yet her SSH remote session on the lab's compute server still won't install. She has been cleaning the wrong machine.

The install errors `[ENOSPC]` and `[EDQUOT]`, shown under **View details** on the error card, mean that a disk or quota is full. The start of the message tells which machine needs room:

* If the message starts with `Couldn't prepare the deploy locally`, free space on the device that runs Claude Desktop.
* Otherwise, free space in the SSH user's home directory on the host.

Her message doesn't begin with that phrase, so the files to clear are in her home directory on the lab server.